A travel-itinerary service needs two things running at once: the SDK executing its flight-search tool, and its own listener showing messages and answering approvals. The developer wants them to shut down together cleanly.

Claude Managed Agents has a TypeScript pattern for this. Here `runner` is the session tool runner from `client.beta.sessions.events.toolRunner`, and `followSession` is the event loop the developer writes:

```typescript
async function runTools() {
  for await (const call of runner) if (call.isError) console.error(`${call.name} failed`);
}
const stop = new AbortController();
try {
  await Promise.all([runTools(), followSession(stop.signal).finally(() => runner.abort())]);
} finally {
  stop.abort();
}
```

`followSession` passes the `AbortController` signal to its requests. When it returns, `.finally` aborts the runner. Since an event stream can fail or end without error mid-turn, `followSession` must reconnect until the turn is over; returning early would stop the runner too.